**Q: Does my app need an ML model to decide when a Claude conversation deserves higher effort, or is there something simpler?**

Often there is. When you use per-message effort on the Claude API to raise effort (how many tokens the model spends) on hard turns only, something must label those turns, and there are two ways to do it. If the application already knows the task type, for instance because the user clicked "debug this" instead of "rename variable", use that directly. If it does not know, a classifier can make the call.

A classifier has costs that belong in your results. The time it takes to answer is part of the wait, and its mistakes count as well: a hard turn marked easy runs at the lower level, and an easy turn marked hard spends extra tokens.